The daily check on a bucket under Enterprise Frontier Safeguards (EFS) can fail, and a key can be revoked or disabled. In those cases Anthropic usually emails the platform's organization, not the platform's customer. The platform passes the news to a customer who holds that key or bucket so they can fix the failure in their cloud account. The email shouldn't be the only signal, so the platform also asks customers with their own bucket to check that new objects keep arriving.